Claude Code's MCP policy evaluation is a sequence of three checks that runs before an MCP server loads, including a server defined in `managed-mcp.json`. First, Claude Code merges the `allowedMcpServers` entries from the settings scopes that count. Second, it compares the server with `deniedMcpServers`. Third, it compares the server with the allowlist, a step that some servers skip. The sequence repeats whenever a user reconnects a server or turns a disabled one back on in `/mcp`. In-process `type: "sdk"` servers registered by the app that started the session, apart from the desktop app's connectors, skip all three checks.